A warehouse-inventory team runs Claude Managed Agents in a self-hosted sandbox and wants the agent to query a supplier's API, which is not an MCP server. The API needs a service-account credential. Vault `environment_variable` credentials are not yet supported in self-hosted sandboxes, so the team is considering copying the credential into the container.

Moving the authenticated call to the team's own side avoids that. The pattern has three parts:

1. The team declares a custom tool on the agent, with no credentials in the declaration.
2. When the agent emits an allowed `agent.custom_tool_use` event, the orchestrator executes the supplier call using its own credentials. The orchestrator is the team's process that reads the session's SSE stream.
3. The orchestrator responds with a `user.custom_tool_result` event carrying the outcome.

The container never sees the secret, whether it is an API key, a token or a service-account credential. The approach covers CLIs as well as APIs.